The code execution tool is one of the tools available to Claude on the Claude API. Two capabilities that it supports are file upload and container reuse. File upload lets a developer supply files for use with the tool. Container reuse means that a container can be used again, so a new one isn't needed each time.